**Exit code 1 and no answer from `claude -p`**

A non-interactive Claude Code run can send its request and still end with exit code 1 and no answer. One cause is a permission tool that isn't connected. Claude Code doesn't hold back the prompt in that situation; it stops only when the first tool call arrives. The error it prints says that the MCP tool passed via `--permission-prompt-tool` was not found, so the tool given to that flag is the thing to check.